Traffic graphs at a solar installation company show far fewer than 600 calls a minute, yet its Claude housekeeping service still receives "too many requests" now and then.

Claude Platform's Compliance API has other limits besides the shared 600 requests per minute. A 429 can also come from:

- the second request budget on the remote session endpoints (sessions that run in the cloud);
- the lower limit on the remote session list with `order_by=updated_at`;
- the Security posture endpoint's own lower limit;
- a separate delete budget, which project or file deletes in the new projects experience can exhaust.

For these, the service waits the seconds in `retry-after` and retries. Logging which endpoint was refused narrows the cause. One more 429, "Server busy reading large transcripts", might come from the local session messages endpoint on a very large session; it is not a rate limit and not a limit on the organization.